**What values does in-app AWS sign-in need?**

*Our staff don't have AWS tooling installed, so we want them to log in through IAM Identity Center from within Claude Desktop on 3P. What should I collect from our AWS team before I fill in the Bedrock credentials card?*

Choose **Interactive sign-in** as the **Credential kind**, then enter five values for Amazon Bedrock:

| Field | Example |
| - | - |
| AWS region | `us-west-2` |
| AWS SSO start URL | `https://d-xxxxxxxxxx.awsapps.com/start` |
| AWS SSO region | `us-east-1` |
| AWS SSO account ID | `123456789012` |
| AWS SSO role name | `BedrockInference` |

Replace the examples with your organization's values. **Bedrock base URL** and **Bedrock service tier** are available but optional. The bearer token and profile fields stay hidden with this credential kind.